A hackathon team has a text box and a Run button for their logo-ideas app. Tomás, who writes their backend, is unsure what should happen first when someone presses the button.

Anthropic's AskUserQuestion HTML previews demo, a TypeScript app built on the Claude Agent SDK, gives him the opening sequence. First, the browser sends the typed prompt to the Node.js server over WebSocket. Second, the server calls the SDK's `query()` function and starts streaming.

The browser doesn't call `query()` itself, because the SDK spawns the Claude CLI as a subprocess and `query()` therefore lives on the server. Everything later in the round trip follows from those two steps: Claude's calls to `AskUserQuestion` (the tool for clarifying questions), the user's picks and the final plan. The demo server also maps the streamed events to status updates.